**The Enable Claude Tag in Slack switch**

**Enable Claude Tag in Slack** is a switch at `claude.ai/admin-settings/claude-tag` that turns Claude Tag, Claude's presence in a paired Slack workspace, on or off for a Claude organization. An Owner turns it on to fix the reply "Claude Tag has been turned off for your Claude organization". To verify, mention `@Claude` in Slack afterward: if the switch was the problem, the mention gets a normal reply. A compliance configuration on the organization can lock the switch so that even an Owner can't turn it on.